**Design note: handing research from one Claude API session to the next**

**Goal.** A research agent works over several sessions, and later sessions should build on earlier findings.

**Approach.** The agent gets Claude's memory tool, which saves notes to a persistent `/memories` directory. The alternative would be to place all prior knowledge in the first prompt of every new session. Memory replaces that with just-in-time retrieval, meaning the agent fetches the relevant pieces from `/memories` when it needs them.

**Evidence.** The Claude Cookbook context engineering tutorial (March 20, 2026) ran one follow-up task, a synthesis covering eight model organisms, under two conditions. Starting from an empty `/memories`, the agent made 8 file reads and 2 memory operations, and context peaked at 333,977 tokens. Given the previous session's notes, it made 4 file reads and 3 memory operations, with a peak of 172,623 tokens. One extra memory operation accompanied four fewer document reads.

**What this design leaves unsolved.** Notes written to `/memories` do not shrink the window of the session that writes them. In the same tutorial, the first research session ran with the memory tool enabled and still reached 171,935 tokens of context after reading four reviews and saving its comparison.

**Division of labor.** Memory addresses the cross-session problem only. Growth within a session belongs to two other Claude API features: tool-result clearing, which drops old tool results that can be fetched again, and compaction, which condenses the context window into a summary. This agent uses memory to carry findings forward, and if a single session's context needs to be controlled, clearing or compaction is the feature to add.